Developers of MCP connectors for Claude can skip three chores: registering Claude ahead of time, keeping a database of clients, and running a Dynamic Client Registration (DCR) endpoint. This works when Claude presents an HTTPS URL as its `client_id` and the authorization server retrieves Claude's registration details from that URL during the `/authorize` request. The mechanism is the Client ID Metadata Document, abbreviated CIMD and specified in draft-ietf-oauth-client-id-metadata-document.